**Q: I've finished intake for a demand letter in the litigation-legal plugin. What does the drafting command do besides write the letter?**

A: The second step of the demand-letter workflow in the Litigation Counsel plugin (`litigation-legal`), from Anthropic's claude-for-legal repository, is this command, where the slug is the name of the letter's folder:

```
/litigation-legal:demand-draft [slug]
```

It does four things. It runs an FRE 408 / privilege / waiver checklist, drafts the letter as a `.docx`, writes `checklist.md` (the post-send checklist for delivery, copies, calendared deadlines and follow-up), and offers to create a matter. It follows `/litigation-legal:demand-intake [title]`, which writes `intake.md`. The resulting letter is a draft for attorney review.